**I'm adding code mode to my MCP client, and I'd like the model to write Python, or maybe TypeScript. Does anything exist for sandboxing those?**

There's an example runtime for each in MCP programmatic tool calling (code mode, where the model's script calls MCP tools from a sandbox), and both are young.

For Python, there's Monty, a minimal Python interpreter built for AI use cases. It has no I/O by default, its host language is Rust, and it's experimental.

For TypeScript, there's pctx, which brings code mode concepts in as a library with low-level Rust support. Its host language is Python or Rust, and it's early-stage.

Neither is endorsed by MCP, so evaluate how mature each is before you depend on it.